Some Claude support chatbots face an incredibly varied range of tasks. One design for that situation splits the work into specialized conversations, each equipped with dedicated system prompts and tools, and places a decision tree in front to direct customers to them. The component in the tree that takes the customer's first query and routes it onward is a separate intent classifier.